**When my sync job hits `tag_value_not_on_list`, can it always fix things by adding the value automatically?**

Only in one of two cases. In the Claude Admin API for project tags (beta), this `400` error comes from a tag key that accepts only the values on its list, and it means that the value you sent isn't active on that list. If the value is simply missing, adding it is the fix, and you can then set the tag again. If the value is on the list but archived, an owner has to restore it. Your job should therefore have a second path that hands archived values to an owner. When the request had several tags, note that the error doesn't name the one that caused it.